`gcloud services enable` turns on the three Google Cloud services that an Enterprise Frontier Safeguards (EFS, beta) platform needs before creating buckets or keys for Claude models on Google Cloud (Google managed). Run it in each project that will hold a bucket or key:

```bash
gcloud services enable \
  storage.googleapis.com cloudkms.googleapis.com iam.googleapis.com \
  --project=BUCKET_PROJECT_ID
```

Choose bucket details with care: the name must be globally unique, and neither the name nor the location can be changed later.